An illegible span in a scanned clinical note should be flagged with this null reason:

```
null_reason: "mentioned_unclear"
```

The instruction accompanies a stated limit: when the input is a low-quality scan, the extraction can be no better than the OCR allows. OCR and scanned-document quality is one of the problems that Anthropic's clinical-note-extract skill, in the healthcare plugin of anthropics/healthcare, lists in `failure-modes.md` as outside what it solves.